An organization with contracted Claude rates can make its Claude apps gateway count spend at those rates, so developers' spend caps and the figures from `/effective` follow the contract. Without this configuration, the spend meter charges USD list price. Figures are still expressed in USD and are still estimates. The section of `gateway.yaml` that supplies the rates is the optional `pricing` block. Using it takes a gateway server on Claude Code v2.1.227 or newer, and either `admin:` or (v2.1.268 onward) `managed:` holding one or more policies.